**The program and the subscription sit in different organizations**

An e-bike insurer has two Anthropic organizations. Months ago, someone linked its Azure subscription in the Verification Portal from the first one, but the second is now applying for a program. When a link is made for a program, it should come from the organization that has the program or is applying for it. A developer plans to unlink the subscription and link it again from the right place.

That plan fails at its first step, because you can neither unlink a cloud account nor move it to another organization yourself. Removing the verification access granted during setup doesn't help, as the account stays linked. The developer should contact the company's Anthropic account team or Anthropic support and ask for the move. Those same contacts handle unlinking.